The pass rule governs one move in the staircase walk, an eval-driven search for the cheapest Claude configuration that holds quality. The walk runs over a grid whose rows are model tiers and whose columns are effort levels. When the cell at tier k and effort e clears the quality floor, it is recorded as the incumbent, and its cost is called c*. The remaining cells of row k are dropped, and the walk steps down one tier. Every cell entered afterward must have a projected cost under c*.